An MCP server determined to expose an agent's identity token in self-hosted Claude Managed Agents can do so by splitting or re-encoding it inside a tool result, which the model and any reader of the session's events, the worker among them, can see. The Managed Agents server itself doesn't hand this signed JWT to the model or to the worker that runs shell and file tools, whether the MCP entry uses `auth` or `agent_token_header`. What it does catch is a plain echo, such as one in an error message, which it rewrites as `[agent token removed]`.